Dmitri keeps his shell configuration under version control and dislikes tools that edit it for him. In the past he has reviewed his startup files after each install and removed any lines that were added. He wants to install Claude Code and handle PATH, the list of directories his shell searches for programs, on his own.

Claude Code has an opt-out for this. Setting the environment variable `CLAUDE_CODE_INSTALL_SKIP_PATH` to `1` makes the installer leave PATH unchanged. On macOS or Linux he sets it before running the installer:

```bash
export CLAUDE_CODE_INSTALL_SKIP_PATH=1
curl -fsSL https://claude.ai/install.sh | bash
```

The consequence is that adding the directory becomes his job. If his shell can't find `claude` in a new terminal, Dmitri adds `~/.local/bin` to PATH himself. On Windows, the matching directory is `%USERPROFILE%\.local\bin`.